**Setup needed to cap session spend from Python**

Capping the spend of a Claude Managed Agents session from Python, or reading the cost fields on `session.usage`, requires an SDK release that includes the `budget` parameter and those fields. That means version 0.121.0 of the `anthropic` package or later:

```
pip install -qU "anthropic>=0.121.0"
```

On the request side, the calls carry the same beta value as other Managed Agents calls. Passing `betas=["managed-agents-2026-04-01"]` sends the standard Managed Agents beta header, which covers session budgets.